**When was Anthropic's webinar about using Claude for on-call incidents in Slack? I need the date and time.**

Anthropic's webinar "Claude Tag on-call: A new teammate in your incident channel" was scheduled for Oct 15, 2026, from 10:00 to 10:45 AM PT, a 45-minute slot. Claude Tag, its subject, is Claude in Slack as a teammate. The announced plan was to open on an incident, rewind to show how Claude did each step, and finish by walking through setup from settings.